A physical-therapy software company has signed a Business Associate Agreement (BAA) with its cloud provider and none with Anthropic. Its visit-note drafting tool sends patient details to Claude on Google Cloud's Agent Platform, and an engineer assumes the agreement clears the way for keeping encrypted copies of that traffic in the company's buckets.

Holding such copies in a project's Cloud Storage buckets is what Enterprise Frontier Safeguards (EFS), a beta feature, does, but this traffic is excluded. EFS must not be used for traffic that includes protected health information (PHI), and a BAA with the cloud provider makes no exception. The note-drafting requests stay off EFS.

Signing a BAA with Anthropic would not open the door either. When a company has one, EFS is not currently available for its organization on this platform at all. The first limit concerns what the traffic contains; the second applies to the whole organization.